A team manager is told that a colleague's role has been given access to everything, and he wants to know whether that is literally true. In the Anthropic Terraform provider (public beta), the `anthropic_beta_rbac_role_permissions` data source lists a role's permissions, and this role's list shows an `organization` grant with the action `capability_access_all`.

That action is a blanket capability-access mode, and it has two limits. It grants every product-feature entitlement except `inference_hooks_inspection`, which a role holds only through its own row in the permission list. It also does not grant model-access entitlements. To learn whether the colleague's role holds `inference_hooks_inspection`, the manager has to look for a separate item with that action, because the `capability_access_all` row does not imply it.